You can require approval before Claude signs in to one website and let it sign in to another without asking, because the choice is made per login and can be changed afterward. The two permission modes for saved logins (beta, gradually reaching Pro, Max, and Ultra plans in the US) are "Always allow" and the default, "Ask every time." Neither mode hides the site or username from Anthropic. Both also let Claude remain signed in to a site after a sign-in without a new request.